**Q: What's actually on the business-pulse page?**

The business-pulse skill in Anthropic's small-business plugin builds its one-page snapshot around five areas, each tied to particular tools:

- Cash position comes from the ledger, meaning the accounting system: MYOB, NetSuite, QuickBooks, Xero, or Zoho Books.
- The sales trend comes from PayPal, Square or Stripe.
- Pipeline movement comes from HubSpot.
- This week's commitments come from Calendar.
- Urgent watch-list items come from Gmail or Microsoft 365, and from Slack.

On top of those areas, the page names the single most important thing that needs the owner's attention today.